**Worked example: a European analyst learns the DeepIP tool names**

Suppose a patent analyst in Europe wants to use DeepIP, a patent intelligence platform, from Claude. Setup calls for the DeepIP MCP (Model Context Protocol) URL that matches the user's region, so she adds `https://app.eu.deepip.ai/mcp` as a custom connector in Claude and then signs in with her DeepIP account. A colleague in the United States would follow the same steps with `https://app.deepip.ai/mcp`.

She then sorts the connector's seventeen tools by the subject in each name.

- **German case law:** the search tool `searchGermanCaseLaw` and the retrieval tool `getGermanCaseLaw`. A separate `searchCaseLaw` carries no country in its name.
- **PTAB (Patent Trial and Appeal Board) decisions:** `searchPtabDecisions` and `getPtabDecision`.
- **File histories:** `getFileHistory` and `getFileHistoryDocument`.
- **Prior art:** `getPriorArt` and `getPriorArtDocument`.
- **Patents and assignees:** `getPatentDetails` and `searchAssignees`.
- **Other literature:** `searchNpl` and `searchStandards`.
- **Names tied to no single subject area:** `standaloneSearch`, `lookupDocumentsByNumber`, `getDocumentMetadata` and `getChunk`.

To check the count, she adds up each kind. The search tools are `searchAssignees`, `searchCaseLaw`, `searchGermanCaseLaw`, `searchNpl`, `searchPtabDecisions`, `searchStandards` and `standaloneSearch`, which makes seven. The remaining ten are the retrieval and lookup tools: the nine whose names start with `get`, plus `lookupDocumentsByNumber`.